**Batch tools in Claude computer use: benefit and risk**

Batch tools, which execute a list of sub-actions in one tool call, turn a workflow of N mechanical actions into a single round trip instead of N. Anthropic says this meaningfully reduces wall-clock time and output token spend on long-horizon tasks. Its May 13, 2026 article names compounding error as the risk. If action 2 depends on visual state that action 1 changed, and action 1 misses, the rest of the batch operates on stale assumptions, and the agent can drift without ever seeing a screenshot of the actual state.